Giving Claude an automated task in a GitHub workflow takes two things in the basic case: the instructions and an Anthropic API key. The instructions go in `prompt`, often as a multi-line YAML block introduced by `|`, and the key goes in `anthropic_api_key`, taken from the secret `ANTHROPIC_API_KEY`. Both sit under `with:` in a step that uses Claude Code Action, referenced as `anthropics/claude-code-action@v1`.

```yaml
- uses: anthropics/claude-code-action@v1
  with:
    prompt: |
      Please provide a thorough review of this pull request.
    anthropic_api_key: ${{ secrets.ANTHROPIC_API_KEY }}
```